Starting a data warehouse job, setting it to run on a schedule, and keeping watch on it can be handled by Claude for someone with a Eulerian Technologies account. Templated data exports can be launched, scheduled and monitored in the same way. Eulerian's Data Warehouse goes by the abbreviation EDW, and it is one of the capability areas in the Claude marketplace listing for the Eulerian Marketing Platform MCP.